**Billing channels for three Claude cloud offerings**

Claude Platform on AWS is billed through AWS Marketplace. Claude Models on Google Cloud are billed through Google Cloud. Microsoft Foundry, which exposes Claude at Azure-native endpoints, is billed through the Azure Marketplace. Each of these offerings lets a team use Claude while keeping the cloud account and billing it already has, and two of the three route their charges through a marketplace.